**What does Artemis Security credit for its faster deployments?**

Groundwork rather than agents alone. Artemis Security co-founder Dan Shiebler, quoted in Anthropic's "The Claude Code guide for startups" (August 20, 2026), said the increased deployment speed only works "because we've invested deeply in testing infrastructure, codebase organization, and team knowledge systems that let agents ship end to end." He called this the flywheel the company has built with Claude, and described how it turns: "structure your codebase, knowledge base, and team the right way, and every contribution compounds." His comment appears under the guide's third rule, "Trust, but verify."